**Q: How does the vendor agreement review in Anthropic's commercial-legal plugin begin? What are the first stages?**

The `vendor-agreement-review` skill, part of the commercial-legal plugin in the GitHub repository anthropics/claude-for-legal, opens its workflow with three steps. Step 1 is Orient, a single fast read of the whole agreement to collect basic facts such as the counterparty, dollar value and term. Step 2 is the Deal-breaker check, which looks for the one term the team refuses to sign. Step 3 is the Term-by-term comparison, which sets each contract section against the team playbook. That playbook holds the team's own contract positions and lives in `~/.claude/plugins/config/claude-for-legal/commercial-legal/CLAUDE.md`.